**Booz Allen's use of Claude Mythos Preview**

Booz Allen builds and deploys technology for defense, civil, national security and commercial missions. Its security assessments run for a fixed period, and it used Claude Mythos Preview to review far more software than that window would normally allow. It also used the model to identify weaknesses that could be strung together into exploit chains, meaning attacks that link minor weaknesses into a serious path. Anthropic's October 6, 2026 article notes that wider coverage alone wouldn't be enough, because real attacks usually chain small weaknesses across code, configuration, identity and deployment settings, and tracing those links by hand is slow.